Four pieces of infrastructure had to be stitched together by teams that wanted coding agents running in the cloud: somewhere for the agents to run, a view of what they were doing, a means of steering them, and a way to pick the work up locally. Local work had its own gap, since the terminal was its natural home without having been built for the job. These production problems are the challenge set out in Anthropic's case study of Warp.